`REQUEST_TIMEOUT` and `MAX_RETRIES` illustrate self-documenting constants for a Python script in an Agent Skill on Claude Platform. Comments above each value state the reasoning:

```python
# HTTP requests typically complete within 30 seconds
# Longer timeout accounts for slow connections
REQUEST_TIMEOUT = 30

# Three retries balances reliability versus speed
# Most intermittent failures resolve by the second retry
MAX_RETRIES = 3
```

The timeout of 30 is tied to typical request duration and slow connections. The retry count of 3 is tied to a tradeoff between reliability and speed and to how soon intermittent failures clear.